**`user_profile_id` on an EFS external key**

`user_profile_id` is the extra field to set when adding a customer's encryption key for Enterprise Frontier Safeguards (EFS) on Claude Platform through the Admin API. Create and validate the external key as usual, with the customer's user profile ID in this field, and do not go on to the attach step. SDK spellings differ:

| Language | Name |
| --- | --- |
| Java | `userProfileId` |
| PHP | `userProfileID` |
| C# and Go | `UserProfileID` |